**Q: Bash tool on the Claude API: do I write my own definition for it, same as my custom tools?**

It is declared differently. The bash tool and the text editor tool are Anthropic-schema client tools, and you declare such a tool through a date-versioned `type`, meaning a type value that is versioned by date. Like other client tools, the entry goes in the top-level `tools` parameter of your request.

A user-defined tool, by contrast, is described with a `name`, `description` and `input_schema` that you author. Don't assume that all Anthropic-schema tools take identical fields either: each one has its own set of accepted fields, so check what the particular tool accepts before adding properties.